# Support reply: "My Managed Agents search results are empty, but my repository works"

Hello,

Thanks for sending the configuration of your Claude Managed Agents (beta) cloud environment, the object that defines your agent's sandbox:

```python
"networking": {"type": "limited", "allow_package_managers": True, "allow_mcp_servers": True}
```

What you are seeing follows from those settings.

Your GitHub repository works because it is attached to the session. Attached repositories, files and memory stores remain available under `limited` networking, even in the barest case where no other field is set and no host is allowed.

The web tools are a different matter. `web_search` and `web_fetch` run on Anthropic's servers, yet under `limited` networking they obey `allowed_hosts`. Your two flags contribute no hosts for these tools, and your host list is empty, so no call can return a page or a search result.

The symptoms differ by tool. `web_fetch` hands the agent an error result when the URL's host does not match the list. `web_search` drops results that come from unmatched hosts. The 403 in your logs has a third origin: the sandbox itself made a request on port 80 or 443 to a host that is not allowed, and the response names that host.

To fix this, add the sites the agent should read to `allowed_hosts`. Be aware that each host you add for the web tools becomes reachable from the sandbox too.

You asked why a colleague never met this. Neither `unrestricted` networking nor a self-hosted environment limits these two tools. If you want tighter control of them, set `allowed_domains` or `blocked_domains` on the tool's entry in the agent toolset.

Regards,
Support